Ingrid heads client services at an agency with thirty advertisers. She wants to know which accounts her team should look at first this week, and she wants to find out without altering anything in campaigns that other people manage.

`portfolio-check`, included in the Whatagraph Marketing plugin for Claude, fits both wishes. It is a health sweep across every client and ad account in Whatagraph, done in one pass. The sweep is read-only, so it looks at the accounts and changes nothing. What comes back is one table, ordered with the accounts that need attention first, which gives Ingrid her priority list from the top row down. The plugin's listing says to use it when the user manages several clients, which describes her position.